Shortcut, the AI-powered spreadsheet tool built by Fundamental Research Labs, processed almost half a trillion tokens through its platform in January 2026. Anthropic's customer case study lists this volume among the results that the lab achieved with Claude. The figure covers that single month and is given as an approximation: almost, not fully, half a trillion.